# Code review: a setup script that uses `claude mcp add --web`

A developer on a Pro plan, running Claude Code v2.1.330 with a claude.ai login, submitted this script for adding and later deleting a remote MCP server.

```bash
# setup
claude mcp add --web tracker https://mcp.example.com/mcp?team=web&region=us | tee setup.log

# teardown
claude mcp remove tracker
```

**Quote the address.** It contains `?` and `&`, so it needs quotes for the shell to pass it whole.

**The pipe changes the behavior.** With piped input or output, the command doesn't wait for the connection. It prints the link and what to click, then exits. The same happens when Claude runs the command or in a cloud session. The user must still finish on claude.ai and load the tools afterward. A separate early exit, `already connected` or `needs no sign-in from you`, opens no browser and leaves only the loading step.

**Don't count on the name `tracker`.** If the address matches a verified listing in the Anthropic Directory, the user clicks Connect and the connector adopts the listing's name. If Claude Code finds no match, claude.ai shows a form for adding and then connecting it. The script's instructions should tell users to verify the name and address there and to proceed only with a server they trust.

**The teardown line won't work.** `--web` creates a connector on the claude.ai account, and `claude mcp remove` can't remove connectors. Removal happens at claude.ai/customize/connectors; disabling the claude.ai connector is the option for merely stopping its use in Claude Code.

Revised script:

```bash
claude mcp add --web tracker "https://mcp.example.com/mcp?team=web&region=us"
# To remove: visit claude.ai/customize/connectors
```